Nothing errors in a fitness-coaching app, yet its Claude API calls have grown slower and more expensive. Looking through recent changes, the developer finds three harmless-looking ones: the workout tools are now listed in a different order, the system prompt now includes the current time, and users can now correct a message they sent earlier.

Each of these is a typical silent cause of a prompt cache miss. Prompt caching cuts latency and cost only when the beginning of the prompt is byte-for-byte identical to a recent request, and a reordered tool, an interpolated timestamp or an edited earlier message breaks that match.

Cache diagnostics shows where the requests differ. The developer includes the `diagnostics` object on every turn and passes the previous response's `id` as `diagnostics.previous_message_id`. The API then reports whether consecutive requests first diverged in the model, system prompt, tools or message history.